**Besides the new skills, did Anthropic change any of the existing Claude for Teachers skills in August 2026?**

It did, in two ways. For back-to-school in August 2026, Anthropic made accessibility upgrades to the student-facing materials in the existing Claude for Teachers skills. It also incorporated a lesson preparation step into the lesson planning skill. These improvements were announced on August 28, 2026, alongside two new teaching skills, Lesson preparation and Check for understanding.